A freelance translator uses a third-party tool that launches Claude Code for her batch jobs. Its log shows `Managed settings contain invalid entries, including PreToolUse/PermissionRequest hooks that are NOT loaded`, and she has no idea whom to tell.

This stderr block comes from a non-interactive `-p` run and lists hook entries that Claude Code can't load from a managed settings source. The source named at the start of each line decides who acts:

- If the source is `parent managed settings`, the application that launched Claude Code passed that entry in as parent settings. She reports it to that application's developer.
- Whoever administers a listed source fixes or removes each entry the block names.
- Anyone else sends the block to their administrator.

Her lines begin with `parent managed settings`, so the report goes to the tool's developer.